**How planning and examples shape synthetic test data**

The Claude Cookbook notebook "Generate synthetic test data for your prompt template" uses the Claude API, through the Anthropic Python SDK, to invent realistic values for the variables in a prompt template. A variable is a placeholder in double curly brackets, such as `{{DOCUMENTS}}` or `{{QUESTION}}`, and a test case is one value for each of them. The notebook is configured for the model `claude-sonnet-5-5`.

Every test case comes from one helper function that the notebook defines for itself:

```python
result = get_test_data(prompt_template, USER_EXAMPLES, planning_text)
```

Its three arguments are the template under test, a list of example variable values, and the planning text. On the first call the list is empty and `planning_text` is `None`, so Claude writes its own plan inside `<planning>` tags.

That plan has two parts in the notebook's customer support example. It opens with a summary of what the template is for. It then takes each variable in turn and describes who would supply it in production and what a realistic value looks like in length, format and tone. `DOCUMENTS` would come from the company or a developer and run to several hundred words in a neutral, professional voice. `QUESTION` would be typed by a customer, casually, in one to a few sentences.

The second and third arguments steer later calls. When an edited plan is passed in, `get_test_data` appends it to the prompt and tells Claude to follow it instead of writing a new one. When a finished case has been added with `USER_EXAMPLES.append(extracted_variables)`, where `extracted_variables` maps variable names to generated values, the next call uses that example. The aim is an interestingly different case, which is hoped for and not guaranteed.